`model`, `max_tokens` and `tools` hold identical values in both requests of Anthropic's Claude Messages API tool loop example, where Claude calls a weather tool and then answers. The field that differs is `messages`, which has one entry in the opening request and three in the follow-up. The unchanged part is:

```json
{
  "model": "claude-opus-5-6",
  "max_tokens": 4096,
  "tools": [
    {
      "name": "get_weather",
      "description": "Get the weather forecast for a city.",
      "input_schema": {
        "type": "object",
        "properties": { "city": { "type": "string" } },
        "required": ["city"]
      }
    }
  ]
}
```